No SDK is installed on the build machine at a city parking authority, yet its appeals-sorting agent needs a secret-free way to call an MCP server. A plain HTTP request is enough to create the `wag` credential for workload authorization grants in Claude Managed Agents (beta, available by request).

POST to the vault's credentials endpoint, substituting your own vault ID, server URL, and scopes:

```bash
curl --fail-with-body -sS \
  https://api.anthropic.com/v1/vaults/vlt_011CZkZDLs7fYzm1hXNPeRjv/credentials \
  -H "Authorization: Bearer $(ant auth print-credentials --access-token)" \
  -H "anthropic-version: 2026-10-21" \
  -H "anthropic-beta: managed-agents-2026-04-01" \
  -H "content-type: application/json" \
  -d '{
    "display_name": "Tickets",
    "auth": {
      "type": "wag",
      "mcp_server_url": "https://mcp.example.com/mcp",
      "scope": "tickets:read"
    }
  }'
```

The bearer token here comes from CLI sign-in, but any supported credential works in that header: CLI sign-in, Workload Identity Federation, or a Developer API key. Admin API keys aren't supported. Remove `scope` if the agent needs no scopes.